**admin.claude.com/api-keys and its claude.ai counterpart**

The API keys page at https://admin.claude.com/api-keys is one of two places where a Claude Enterprise organization can delete Admin API keys it no longer needs. The other is the **Keys** section of the API settings page in claude.ai, at https://claude.ai/admin-settings/api-access. Inside claude.ai, that page appears as **API** under **Organization settings**. Delete old keys only once integrations have been switched to replacements.